Among the uses of progress updates is restoring notes that vanished after a model change. Progress updates are the short notes that supported Claude models, such as Claude Opus 5.6, write between tool calls. They come back in thinking blocks that are empty by default, not in text blocks. When an app has switched models and the notes between tool calls no longer show as text, set `thinking.display` to `"updates"` on the Messages API, send the `thinking-display-updates-2026-08-18` beta, and display each thinking block that has text.